A freelancer wrote an agent loop that reads only the first item of each response, and it now misses tool requests once Claude starts running scripts. The cause lies in how Programmatic Tool Calling (PTC) works on the Claude API. With PTC, Claude writes code that calls tools from the code execution environment, and a single response can mix several content block types.

One response from `claude-sonnet-4-6` in the Claude Cookbook's Python example (November 24, 2025; Anthropic Python SDK >= 0.72) held 6 blocks and ended with stop reason `tool_use`. It opened with a Code Execution Result block carrying the previous script's stdout. A Text block came next, then a Server Tool Use block with new code, then Tool Use blocks for `get_custom_budget`, the tool that the new code called. His loop should go through every block in the content and treat each according to its type.